Streaming and compaction both work with the Claude SDK tool runner (beta), the helper that automates the tool-calling loop. Compaction comes in two forms, and each has its own beta. Server-side compaction uses the beta `compact-2026-01-12` together with a `compact_20260112` edit in `context_management`. Compaction at a time you choose uses the beta `compact-2026-09-04` instead, and it is limited to the models and platforms named under Availability at `https://platform.claude.com/docs/en/build-with-claude/compaction-on-demand`.